**Will the ip-legal takedown skill tell me whether something is fair use?**

It won't give a ruling. The `/ip-legal:takedown` skill, in Anthropic's claude-for-legal repository, walks through the four fair-use factors and flags them, and an attorney then decides whether to proceed. The skill calls fair use "the paradigmatic uncertain call" and explains the stakes this way: "Sending a takedown or a counter-notice on an assumption is a one-way door." What you get from it is the factor walk-through and a flag for attorney review, on both the sending side and the counter-notice side of a DMCA dispute.